**Q: Our developers picked up Claude Code on their own and they love it. Can't we just let it keep spreading organically?**

Anthropic advises against relying on that alone. In its May 14, 2026 article on Claude Code in large codebases, it says bottoms-up adoption generates enthusiasm but can fragment when nobody centralizes what works. An individual or a team has to assemble the right Claude Code conventions and evangelize them. Anthropic's examples are a standardized hierarchy of CLAUDE.md files (the context files Claude reads automatically) and a curated set of skills (packaged instructions for specific task types) and plugins (bundles of skills, hooks and MCP configs). Without that work, Anthropic says, "knowledge will stay tribal and adoption will plateau."